"And what about a vegetarian version?" a user types into a meal-kit company's chat window, and the answer shows no awareness of the lasagna discussed a moment ago. The Rust backend had built a fresh request containing only the latest question.

With the Anthropic Rust SDK (the `anthropic` crate, in beta), a Claude API conversation continues by appending to the existing params: first Claude's reply, then the user's next turn.

```rust
let message = client.messages().create(&params).await?;

let params = params
    .add_message(message)
    .add_message(MessageParam::user("And what about a vegetarian version?"));
let message = client.messages().create(&params).await?;
```

Here `params` is the `MessageCreateParams` of the first request and `client` is an `anthropic::Client`.

Check the reply before appending it. Three kinds must stay out of the history: a reply that is empty, one that was refused, and one that was cut off in a tool call.